Looking at the automation tab of a forked project, a release engineer wants to know what starts each job and why a newly approved ticket sat idle for a few minutes. The project is riv2025-long-horizon-coding-agent-demo, the archived re:Invent 2025 agent that builds applications from GitHub issues, and its CLAUDE.md lists three GitHub Actions workflows in its workflow table.

`issue-poller.yml` runs on a cron schedule every 5 minutes, finds approved issues and triggers the agent builder, which explains the short wait. `agent-builder.yml` starts on `workflow_dispatch` from the poller and invokes a Bedrock AgentCore session. `deploy-preview.yml` fires on a push to the `agent-runtime` branch, builds the generated app and deploys it to CloudFront.

To skip the poller's wait, the builder can be dispatched by hand:

```bash
gh workflow run "Agent Builder" --repo KBB99/riv2025-long-horizon-coding-agent-demo -f issue_number=ISSUE_NUM
```